Non-determinism in APIs means that identical inputs might yield different outputs from one call to another. Claude users might encounter it even with temperature, the parameter that controls prediction randomness, set to 0, because results at that value are still not fully deterministic. The caveat holds on Anthropic's first-party inference service, and it holds equally for inference that runs through third-party cloud providers.